**Seeing where a Telegram channel setup stands**

A user unsure what to do next with the Telegram plugin for Claude Code can request a status report that closes with a step matched to the current state. With no token, the step is to supply one from BotFather. With a token, the `pairing` policy and nobody allowed, it is to DM the bot and approve the code it returns. The report also covers the masked token (first 10 characters, as in `123456789:...`), the DM policy, allowed senders and pending pairing codes. Running `/telegram:configure` with no arguments, from Anthropic's claude-plugins-official repository, asks Claude for it.